`API Error: Output blocked by content filtering policy` is a Claude Code runtime error reporting that the API's output content filter stopped the response Claude was generating. The wording of the message comes from the API. Two recoveries are available. You can rephrase your last message or take a different approach to the task. You can also step back to a checkpoint from before the turn that triggered the block, either by pressing Esc twice or by running `/rewind`.